Picture four thinking blocks, A, B, C and D, produced in that order during a Claude API conversation with Claude Fable 5.1. Replaying B, C, D is fine, and so are A, B, C and just B, C, because each trims only the ends. Replaying A, C, D leaves a gap where B was, and C, the block after it, fails. Changing the order also fails. On every model with preserved thinking, which validates reasoning sent back in earlier turns, the kept blocks have to form a contiguous window of the original sequence.